A freelance developer has been hired to pull Zoom data into a client's internal dashboard. Filling in a configuration file, he needs to know which address his code should call, and he has also seen a second address mentioned that looks different.

The GraphQL reference in the Zoom plugin, a partner-built plugin in Anthropic's knowledge-work-plugins repository, lists both under its key URLs. The endpoint of the Zoom GraphQL API is `https://api.zoom.us/graphql`. Because GraphQL serves all queries and mutations through a single endpoint, that one address is where his application sends every request. The second address, https://nws.zoom.us/graphql/playground, is the GraphQL playground, which sits on the host `nws.zoom.us` rather than `api.zoom.us`.

His configuration file takes `https://api.zoom.us/graphql`. The reference also notes that the API is in beta and requires signup.